After moving its servers to Azure, a furniture marketplace wants to retire the fixed key that its product-description agents use for the model proxy. The proxy now has an app registration in Microsoft Entra ID.

On the self-hosted Claude Managed Agents server, with `inference.provider: gateway`, the old setup used the `env` supplier. That supplier requires `inference.credentials.env.var`, which holds the name of the environment variable containing the key, not the key itself:

```yaml
inference:
  credentials:
    supplier: env
    env:
      var: PROXY_KEY
```

The new setup uses the `azure` supplier, which sends tokens issued to the server's own Azure identity. It requires `inference.credentials.azure.scope`, the scope that the server requests tokens for. Build it from the application ID URI or the application ID of the gateway's app registration, followed by `/.default`:

```yaml
inference:
  credentials:
    supplier: azure
    azure:
      scope: "<application-id-uri>/.default"
```